To judge how well a potential client matches its offerings without anyone piecing the picture together by hand, Blank Metal uses a tool that draws simultaneously on every plugin and custom-built skill the firm has. Each incoming lead triggers four actions: a fit rating is scored, a deal is created in HubSpot, contact info is pulled, and a summary goes to Slack. The tool is the lead processor plugin, which Chief Revenue Officer Elli Rader built in Claude Cowork.